Processed results and calculated values are stored apart in the Allotrope Simple Model (ASM) hierarchy that the instrument-data-to-allotrope skill of Anthropic's bio-research plugin describes in its Field Classification Guide. Processed results sit next to a `data-processing-document` inside each entry of `processed-data-document[]`, and that array belongs to the `processed-data-aggregate-document`. Calculated data takes the form of `calculated-data-document[]` entries, which belong to the `calculated-data-aggregate-document`.